A developer who needs a URL notified when a customer-owned storage bucket fails Anthropic's daily check, or when a customer-managed encryption key stops working, registers that URL through the Admin API under `/v1/organizations/webhooks`. For some event types the Claude Console does the same job. The feature behind this is organization webhooks, in beta on the Claude API under the header `webhooks-2026-10-07`. It also defines events about user profiles, which Anthropic doesn't send because their delivery isn't live.